**Q: We push Claude Desktop config through MDM, not the Enterprise Admin Console. Do we still have to deploy a helper script for the Box secret?**

You can skip it. When the configuration for Claude Desktop on third-party inference is managed through MDM or a bootstrap server instead of the Enterprise Admin Console, the Box entry can carry the client secret inline:

```json
{
  "name": "Box",
  "transport": "http",
  "url": "https://mcp.box.com",
  "oauth": {
    "clientId": "YOUR_BOX_CLIENT_ID",
    "clientSecret": "YOUR_BOX_CLIENT_SECRET",
    "authorizationServer": ["https://api.box.com"]
  }
}
```

Replace the two placeholders with the client ID and client secret generated in the Box Admin Console. The helper script belongs to the console setup, because the Enterprise Admin Console stores client secrets only for Google Desktop-app clients.